**My dynamic workflow finished, but the results were mediocre. My instinct is to swap the model and rewrite the system prompt. Good first move?**

Hold off on both edits until you have read the workflow. With dynamic workflows in Claude Managed Agents, where many agents run in phases as a background workflow run, the agent writes the workflow itself. You did not author it, so any change made without looking at it is a guess about what actually ran.

Read the workflow the agent wrote first, and decide what to adjust after that. The order is the same whichever result you want to improve: better output, as in your case, a faster run, or a cheaper one.